**Resize factor and inverse scaling**

The resize factor is the number by which your application shrinks a screenshot or zoom image before returning it to Claude's browser use tool (`browser_toolset_20260801`). Shrinking is your job because the API does not downscale toolset images. It rejects any image above the model's size limits, or above the stricter per-image limit in force once a request holds more than 20 images. Claude's coordinates are scaled by the inverse factor before dispatch, as in this Python example:

```python
factor = 0.5
x, y = round(target["x"] / factor), round(target["y"] / factor)
```